**Who is allowed to change retention on Claude Enterprise?**

*Q: Regular member on our Claude Enterprise org. Can I set the data retention period myself?*

A: Not unless you hold one of two roles. Setting custom data retention periods, which determine how long Claude stores an Enterprise organization's chats and projects, requires either the Primary Owner role or the Owner role. If you have neither, ask a person in your organization who does. That person should know before saving that any data falling outside the new period is deleted immediately, and that deleted data cannot be recovered.